**Looking for a header slot that isn't the answer**

A museum's audio-guide chatbot talks to Claude through Amazon Bedrock (bedrock-runtime). Visitors chat for a whole afternoon, and the developer wants earlier exhibits summarized while the tour goes on. She has been trying to work out which HTTP header should carry the opt-in.

The feature is background compaction: a separate request produces a summary block that later replaces the messages it covered. On bedrock-runtime it is in beta and reached through the InvokeModel API. There, the beta name `compact-2026-09-04` travels inside the request body.

She also confirms that her model is on the bedrock-runtime list, which includes Claude Sonnet 5.6 and Claude Haiku 5.5. The swap then follows the usual steps: count the messages sent, keep appending new turns, and replace the counted messages once a response arrives with `stop_reason` `"compaction"`.